Chyngyz Dzhumanazarov, a co-founder and CEO, is quoted on Anthropic's customer support solutions page on the subject of accuracy. The testimonial reads: "Claude Sonnet delivers the best accuracy, which is crucial for our highly sensitive use cases like refunds and cancellations." It is the CEO's own assessment, and it names the Claude Sonnet model without giving a version number.